`pause_turn` signals that the Claude API's server-side sampling loop used up its iterations. That loop is how the API runs server-side tools, meaning tools such as code execution and web search that execute on Anthropic's infrastructure instead of in your code. The loop has an iteration limit, and on reaching it the API returns a response with `stop_reason: "pause_turn"`. The turn is not finished at that point, and the client continues it with another API request.